**Claude Team plan: when are we billed, and how is the renewal amount worked out?**

A Claude Team plan purchased directly on the web is invoiced at the start of each billing cycle, for the seats on the plan at that moment. The cycle is either a month or a year, depending on your billing interval.

On a monthly plan, the renewal invoice charges the monthly seat price times the number of seats. On an annual plan, it charges the monthly seat price times 12, times the number of seats. Ten seats billed annually therefore cost 120 times the monthly seat price. Either way, a renewal charges the full price for every seat, with tax calculated from your billing address.